**Q: What exactly is a "parent organization" in Claude's SSO setup? I keep seeing the term and I'm not sure it applies to us.**

A parent organization is the entity where single sign-on (SSO) settings are stored for Claude and Claude Console. It sits above your individual organizations, and its settings can be shared by several Claude or Console organizations at once. When multiple organizations are linked to the same parent, they share domain verification and SSO configuration instead of each keeping its own. The arrangement helps most when a company has a Claude organization on a Team or Enterprise plan and also a Claude Console organization, because both can use one verified domain and one SSO setup.